**Q: A blog post gave me a speedup number for Claude API fast mode. Can I put that in my proposal?**

Use your own measurement instead, because seconds depend on the model, the workload, traffic load, time of day and the network. First read the Fast Mode documentation for three things: what it speeds up, what its price multiplier applies to, and which features it can't be combined with. Then set the `speed` field and time it on your workload. Count the added cost against your cost limit. In the proposal, place the fast mode result next to what the no-cost changes deliver by themselves, such as a specified output shape or a lower effort level, so readers see what the extra dollars buy.